# How a `/matter-intake` session ends, in order

The litigation-legal plugin in Anthropic's claude-for-legal repository gives in-house litigation counsel a skill called `/matter-intake` for bringing a new matter into the portfolio. Its closing stages run as follows.

**First, the last intake topic.** The questions end with the initial posture, a one-paragraph theory covering our story, their story and the pivot fact. The skill captures what the user says here. It does not decide the theory, and it does not invent one.

**Next, the preview.** The skill instructs Claude to display two things before writing them: the row intended for the matter log, and the content of `matter.md`, the matter's narrative intake file. They are presented with the words "Here's what I'll write. Flag anything wrong or thin before I commit."

**Then, the write.** One structured YAML row for the new matter, laid out according to the log's schema, is appended to `~/.claude/plugins/config/claude-for-legal/litigation-legal/matters/_log.yaml`. Uniform rows in that file are what let the plugin's status skill roll up the portfolio.

**Finally, the next-steps decision tree.** Claude is told to close with the tree defined under `## Outputs` in the plugin's CLAUDE.md file. The tree has five default branches:

1. draft the X
2. escalate
3. get more facts
4. watch and wait
5. something else

These defaults are described as "a starting point, not a lock-in," and the options are to be customized to what the intake just produced. The lawyer picks the branch.